The Benevity connector in Claude suits two common kinds of search in Benevity's nonprofit database. Interest-based discovery starts from a cause, as in "Find nonprofits working on ocean conservation in the Pacific Northwest". Local charity research starts from a community, as in "What community organizations serve homeless populations in Denver?" Both are open to users on paid Claude plans.